**Controlling thinking on Claude Sonnet 5.6**

*On earlier Claude models I turned thinking on and set `budget_tokens` by hand. I assume Sonnet 5.6 works the same way?*

It works differently. What you describe is extended thinking, the manual `budget_tokens` mode found on earlier models. Claude Sonnet 5.6 (`claude-sonnet-5-6`) uses adaptive thinking, in which the model itself decides how much to think. On Claude Sonnet 5.6 adaptive thinking is always on, so there is nothing to enable.

Your control over its depth is the effort parameter, which steers how much thinking the model does. If you don't set effort, Claude Sonnet 5.6 uses `medium`, the default on the Claude API.